**Versioned .docx drafts of a cease-and-desist letter**

An outgoing cease-and-desist letter needs a file with no work-product header on it. Inside a matter, that file is saved as `<matter-folder>/cease-desist/<slug>/draft-v<N>.docx`; at practice level the path is `cease-desist/<slug>/draft-v<N>.docx`. Claude is directed to build it with the `docx` skill and remove the header. These instructions come from send mode (`/ip-legal:cease-desist --send`) of the cease-desist skill in the ip-legal plugin, which Anthropic publishes in its claude-for-legal repository on GitHub.